At $8 / $40 per million tokens (input / output), one current Claude model is priced at twice the $4 / $20 of Claude Opus 5.6. It thinks adaptively at all times, starts from `high` effort by default on the Claude API, and has reliable knowledge through June 2026. Its limits are 1M tokens of context and 128K tokens of output. This is Claude Fable 5.2.